Guests of a rooftop bar text a bot to ask whether the terrace is warm enough. Claude Opus 5.6 requests the weather function, the Python code gets 72°F, and the developer is unsure how to hand that number back without losing Claude's reasoning.

The Claude API takes tool output as `tool_result` blocks in a `user` message. The code builds one for each `tool_use` block in `response.content`, with the block's `id` as `tool_use_id`:

```python
tool_results = [
    {
        "type": "tool_result",
        "tool_use_id": block.id,
        "content": "Current temperature: 72°F",
    }
    for block in response.content
    if block.type == "tool_use"
]

messages = [
    {"role": "user", "content": "Is it warm on the terrace?"},
    {"role": "assistant", "content": response.content},
    {"role": "user", "content": tool_results},
]
```

The second `client.messages.create` call sends `messages` in that order: original question, unchanged assistant content, results. The middle entry carries any `thinking` blocks, which must be passed back for the last assistant message.